**Q:** My cost tracker multiplies tokens by the rate of whatever `response.model` says. Does that still hold once I turn on server-side fallback in the Claude Messages API?

**A:** Not reliably. Server-side fallback, a beta feature that reruns a refused request on another model inside the same call, bills each attempt at the prices of the model that ran that attempt. A single request can involve more than one model, and `response.model` names only the one that answered.

Say you request `claude-opus-5-5` and `claude-opus-5` takes over: Claude Opus 5.5 prices govern the first attempt, and Claude Opus 5 prices govern the second. The response's `usage.iterations` array lists the attempts with their `model` and token counts, and a `fallback_message` entry shows that a fallback model ran. Anthropic's server-side fallback pricing guide explains how to read the billing.